# Incident review (hypothetical): a triage agent loses its ticket tools

**Context.** A ticket-triage agent in Claude Managed Agents reaches an MCP server through a `wag` credential. Workload authorization grants (WAG, in beta) let the agent authenticate as itself: Anthropic signs a short-lived grant and trades it at the server's authorization server for an access token.

**What was seen.** Turns finished, yet no tickets were touched. The sessions' events held a `session.error` of type `mcp_authentication_failed_error`.

**Why turns still finished.** A token failure at connection time does not stop the turn, which carries on without that server's tools. Had the failure come in the middle of a tool call, the evidence would have been an `agent.mcp_tool_result` event with `is_error` set.

**What the error type showed.** `mcp_authentication_failed_error` indicates a refused grant or token. An unavailable token endpoint produces `mcp_connection_failed_error`, so the team looked at authorization and not at an outage.

**Why recovery lagged.** After correcting the agent's access on the server, the on-call engineer started fresh sessions and expected instant success. Once an authorization server has refused a grant, Anthropic backs off before sending the next one, and new sessions are subject to the same backoff. A further message to a session is the ordinary retry. An immediate token request requires replacing the credential, meaning that the old one is archived or deleted and a new one is created.

**A second cause that was considered.** Anthropic limits how many grants it signs for one organization each minute. When the limit is exceeded, calls needing a new token fail until the next minute begins.

**Actions.** Alert on `session.error` as well as on tool results that have `is_error` set, and add credential replacement to the recovery steps.